On the laptop of a Python developer building a Claude chemistry-homework tutor, both `node` and `bun` return "command not found." The Claude API skill's eval runner, `runner-scaffold.mjs`, needs one of them, yet nothing has to be installed. This situation is common in Python-only projects, and the workflow's answer is to write the runner in the project's own language.

What stays fixed is the output contract. The Python runner writes `results.jsonl` rows with per-case scores, one transcript per case and repetition at `traces/<id>_rep<k>.json`, and an `errors.jsonl` file, and it names variant directories exactly `baseline` or `v<N>`. Field names follow the field reference that the skill keeps in `shared/evals/report/`. The runner also retains the scaffold's properties, such as resume, backoff and the user-approved harness-integrity gate.